The reg-gap-analysis skill, part of the privacy-legal plugin in Anthropic's claude-for-legal GitHub repository, compares a new or changed regulation with a team's current privacy policy and practice. While scoping the delta, meaning what is new relative to rules the team already follows, it places the regulation into rough categories. There are six: baseline data-protection or privacy law, sector-specific overlay, AI-specific regime, data broker or ad-tech regime, breach-notification regime, and cross-border transfer regime. Research into the specifics follows the categorization.